**How to ask for higher Claude API limits, by platform**

A rate limit caps API usage over a period of time, and the monthly spend cap bounds what an organization can spend per calendar month. Both are requested through the same button.

1. **Gather evidence.** The Claude Console's Usage page (platform.claude.com/spending/api-usage) carries two rate limit charts in addition to its token and request charts. Use them to judge remaining headroom, find peak periods and settle on the limits to request. They also help you improve your caching rate.

2. **Rule out workspace settings as a fix.** An organization can give each of its workspaces spend and rate limits so that overuse in one doesn't starve the others. These settings can never push usage above the organization's own limits, so they are not a route to more capacity.

3. **Submit the request.** Open the Rate limits page, platform.claude.com/spending/rate-limits.
   - On the Claude API, select **Request tier increase**.
   - On Claude Platform on AWS, the button for rate limits and the spend cap is labeled **Request higher limits**.

4. **Check permissions on Claude Platform on AWS.** The person using **Request higher limits** must hold the Admin role in the Claude Console and must also have two IAM actions:

```
ListAccountRateLimitIncreaseRequests
CreateAccountRateLimitIncreaseRequest
```

   The role and both actions are needed together.

5. **Escalate if time is short.** For the Claude API, Anthropic support is able to raise limits as well. Contact it at support.claude.com for urgent needs.